Marcus uses Claude Code inside WSL on his Windows desktop, and his web shop's code is stored under `/mnt/c/`. When Claude searches for every use of a discount function, the search drags and reports fewer places than Marcus knows are there.

This matches a known behavior of Claude Code on WSL: working across file systems carries disk read performance penalties, and these may produce slow searches or fewer matches than expected. His project is on the Windows filesystem, which is the cross-filesystem case.

Three remedies apply. Marcus can narrow his searches to particular directories or file types, move the project to the Linux filesystem under `/home/` if possible, or consider running Claude Code natively on Windows instead of through WSL.